**Getting strategic guidance from a stronger model within one request**

An agent's working model sometimes reaches a point that calls for deeper reasoning than the rest of the task. On the Claude API, that model, called the executor, can ask a higher-intelligence model for a plan or a course correction partway through generation and then carry on running the loop itself. The developer makes no additional calls, because the whole consultation takes place on the server within the same request. This capability is the advisor tool, in beta as of May 13, 2026.